**What's the easiest way to fool myself when optimizing against an eval?**

*I've tuned plenty of systems, and I'm about to do the same for a Claude-powered app. Which trap should I watch for most closely?*

Watch for tuning on the same cases you score on. In eval hill-climbing you improve the app in rounds by reading failures and changing the code in response. If the cases that shaped those changes are also the ones that produce your final score, the improvement you see can mislead you. The `/claude-api hillclimb` workflow names this as a pitfall, and it separates the two roles: the cases you read while iterating belong to the process, and the figure that counts at the end is the test-set change from the starting point.